A platform engineer at a parcel-tracking company sets up Claude access for each new build pipeline by clicking through the Claude Console. She wants a script to do it and needs to know where to send the requests.

Claude Platform's Admin API manages Workload Identity Federation (WIF) resources programmatically. WIF has three resource types: federation issuers (registered OIDC identity providers), service accounts (non-human identities), and federation rules, which bind an issuer to a service account. The endpoints for all three live under `https://api.anthropic.com/v1/organizations/`.

Each request from her script must carry two things: the API version header and the access token. That token is an OAuth bearer token with the `org:admin` scope, which Anthropic grants only to users and service accounts with the admin role. She can get it from her own `ant` CLI login or from a federated admin service account.